**Stopping anyone from registering a client for your MCP server**

An open `registration_endpoint` on the authorization server that protects a Model Context Protocol (MCP) server means that registering a client is possible for anybody. What to do depends on your clients. Where they rely on the feature, narrow it with measures like rate limits and trusted hosts. Where none of them needs it, turn it off. The feature in question is Dynamic Client Registration, abbreviated DCR.